Sellers on a platform and a company's in-house operations team are both people running a store, and a single agent design on Claude serves either group. It has a dedicated backend interface over the business's pricing, campaign, analytics, inventory, and catalog systems. In the open-source Claude for commerce blueprint this agent is called the merchant agent, and it sits alongside a shopping agent that customers use inside the app.